**Where did Connect tokens go? My MCP tunnel page in claude.ai doesn't have that section, and there's no banner telling me anything either.**

That combination marks a research preview tunnel in an organization that doesn't have access to MCP tunnels. Access from the research preview does not carry over, so having taken part in it doesn't give your Claude Enterprise organization access now.

Ask your Anthropic account team for access to MCP tunnels. Then open the tunnel's page again under **Organization settings > Tunnels** and choose your migration path from what it shows at that point. Hold off on migration steps until then, because steps for the wrong starting point can cut the tunnel off. The research preview tunnel keeps working in the meantime.